**Q: I've built comp tables for years and want to know the exact pulls. Which historical and market data does S&P Global's earnings-preview-single skill fetch per ticker, and with what parameters?**

Phase 3 (Competitor Analysis) of the earnings-preview-single skill, in the S&P Global plugin of the anthropics/financial-services repository, runs the same calls for the subject company and every selected competitor. Prices cover the last 12 months and come from `get_prices_from_identifiers` with `periodicity="day"`. Diluted earnings per share come from `get_financial_line_item_from_identifiers` for `diluted_eps`, with `period_type="quarterly"` and `num_periods=8`, which gives eight quarters. The latest market cap comes from `get_capitalization_from_identifiers` with `capitalization="market_cap"`. Consensus estimates for upcoming quarters are fetched with a separate call.